**Test plan: a prefix-stability check for Claude API conversations (Python)**

*Property under test.* For prompt caching to work in a growing conversation, each request's prompt has to reappear byte for byte at the start of the next one. New content is allowed only at the end, in the turn just appended.

*Why a test is needed.* Reviewers rarely catch nondeterministic serialization, a dependency that reorders keys or fields, or a value that is constant during one request and different in the next. Real consecutive payloads expose all three.

*Input.* The full JSON bodies of several consecutive requests, captured as sent.

*Normalization.* Remove `cache_control` markers and nothing else. The marker that follows the newest turn differs in every adjacent pair, but it never causes a miss, since previously marked blocks remain cache hits. Keys are deliberately left unsorted so that reordering fails the test.

```python
import json

def strip(x):
    if isinstance(x, dict):
        return {k: strip(v) for k, v in x.items() if k != "cache_control"}
    if isinstance(x, list):
        return [strip(v) for v in x]
    return x

def check(prev, curr):
    a, b = strip(prev), strip(curr)
    for part in ("tools", "system"):
        assert json.dumps(a.get(part)) == json.dumps(b.get(part)), part
    assert len(b["messages"]) >= len(a["messages"]), "history shrank"
    for i, (m, n) in enumerate(zip(a["messages"], b["messages"])):
        assert json.dumps(m) == json.dumps(n), f"messages[{i}]"
```

*Procedure.* Call `check` on every adjacent pair. It walks `tools`, `system` and `messages` in render order and stops at the end of the earlier request's history.

*Reading a failure.* The first assertion that fails marks the earliest divergence inside the overlapping region, which is the point where the cache was invalidated.